# Troubleshooting: declaring the computer use and browser use toolsets in the Claude API

**Situation.** You copied the pattern of another Anthropic-provided tool, such as `{ "type": "bash_20250124", "name": "bash" }`, and are unsure which name or screen size to give the computer use or browser use entry in the `tools` array.

**Resolution.** Neither toolset entry takes a `name`. The `type` string is enough to declare each one. For computer use, which operates a full desktop:

```json
{
  "tools": [{ "type": "computer_toolset_20260801" }]
}
```

For browser use, which operates inside webpages:

```json
{
  "tools": [{ "type": "browser_toolset_20260801" }]
}
```

**"Where do the display dimensions go?"** They are left out, because the `computer_toolset_20260801` entry takes none. Coordinates are expressed in the pixel space of the screenshots that your application returns, so interpret a click position against the screenshot you sent.

**"I want to disable part of the toolset."** Both entries have a `configs` field for this purpose. On the computer use entry it switches off individual actions. On the browser use entry it switches off individual member tools, the separate tools that make up the toolset.

**"My web task depends entirely on pixel positions, and I would like to target page elements."** Check which toolset you declared. Computer use works from screenshots with mouse and keyboard actions. Browser use adds page-aware member tools such as `read_page`, `find`, `form_input` and `get_page_text` next to clicking and typing, which allows Claude to act on element references as well as on coordinates. For a task that never leaves the browser, declare `browser_toolset_20260801`.